**Q: Could a repository just set `enabled` to `false`, or turn on the weaker modes, to escape Claude Code's Bash sandbox?**

Not once repository loosening is restricted. That restriction needs Claude Code v2.1.285 or later, with managed settings setting `sandbox.enabled` to `true`, plus either `sandbox.network.allowManagedDomainsOnly` set to `true` or `sandbox.allowUnsandboxedCommands` set to `false`.

Claude Code then disregards a `true` value in the repository's `.claude` settings files for `enableWeakerNestedSandbox`, `enableWeakerNetworkIsolation`, `allowAllUnixSockets` or `allowLocalBinding`. It also disregards a repository's `false` value for `enabled` or `failIfUnavailable`, with one condition: that same key has to be `true` in user settings.